**Q: Which outside systems does commercial-legal connect to out of the box?**

Four. The Commercial Counsel plugin (`commercial-legal`) in Anthropic's claude-for-legal repository ships with these connectors configured in its `.mcp.json` file:

- **Ironclad**, for contract lifecycle management
- **DocuSign**, for signature status and envelope tracking
- **Slack**, for searching messages, reading channels and finding discussions
- **Google Drive**, for searching, reading and fetching documents

The plugin's README labels Slack and Google Drive as the "general bucket." A research tool such as CourtListener, which the README recommends connecting first for citation checking, is not among the four connectors in this list.